One request or two: both work when a customer brings a key along with their bucket. You can include the key in the Claude Admin API call that attaches the bucket, or follow up with a separate call afterward, holding all traffic until the key is in place. This choice arises when enabling Enterprise Frontier Safeguards (EFS) in a linked workspace, one bound to that customer's user profile.